Two logistics firms use the same customer-support chatbot service, which calls the Claude API through the vendor's organization. The vendor's engineer worries about one scenario: someone at the first firm sends requests that lead to a safety action, and the second firm loses its chatbot as a result.

User profiles on Claude Platform address this. A user profile represents one end customer, meaning a person or company that uses Claude through the vendor's product. With a profile for each end customer, a safety enforcement action such as a restriction or a ban can apply to that one profile instead of the vendor's whole organization. When it does apply to the first firm's profile, the second firm's requests are unaffected.

The engineer creates two profiles with `POST /v1/user_profiles`, one per firm, and sends each profile's ID on that firm's requests.